**The Compliance API rates one of our controls `failed`, but the Security posture page shows Passed. Is that a bug? What do the ratings mean anyway?**

The mismatch can happen because of an attestation that `GET /v1/compliance/organizations/{organization_id}/security_posture` does not return.

A control's `rating` is its overall result and follows from its `status`. There are four values:

- `passed` includes a control with an accepted risk in effect, whether automatic or manual.
- `failed` means that the control failed.
- `not_attested` marks a manual control (one that only a person can check) with no attestation in effect.
- `descriptive` means not rated, which covers controls that do not apply or could not be read.

More ratings can be added. Read an unknown one as not passed.